# Design note: spend ceilings for sessions that involve several agents

A Managed Agents session in the Claude API (beta) can run more than one model, which affects how the `budget` parameter of `POST /v1/sessions` behaves.

**What a budget does.** `budget` is an enforced ceiling on the session's spend, expressed in cents, so "500" means $5. A request without it produces an uncapped session.

**The pricing condition.** The check extends beyond the main agent. The agent's model and each callable agent's model must all have a public list price. Otherwise the request is rejected with reason `model_not_budgetable`. A design that caps spend should therefore review the models of all callable agents before adding `budget`.

**Seeing the orchestration setup.** The returned session object carries `agent`, a snapshot of the agent taken when the session was created, and inside it `multiagent` describes the orchestration. It takes one of three values:

- Null, for a single-threaded agent.
- An object with `type: "coordinator"`. Its `agents` array holds full definitions of the agents that the coordinator may spawn as session threads, each with its own `model`. The array can also hold entries with `type: "advisor"`, each naming a model that the primary thread may consult mid-turn.
- An object with `type: "multiagent_20261001"`, which has three members. `advisor` states whether the primary thread can consult an advisor model, `subagents` whether the agent can spawn session threads, and `workflows` whether it can start workflow runs.

Logging code should handle all three cases.